**Why a nonconformance report is not restyled**

A nonconformance report (NCR) has a contractual shape, so giving it a house style "would make it wrong, not nicer." The layout therefore comes from a controlled template belonging to the plant or the customer, collected during `onboarding`. Five elements are filled into it: identification, the cited requirement, the measured condition found, the affected quantity along with the reasoning behind it, and a disposition-pending flag. The skill that produces NCRs this way is `ncr-writeup`, from the Claude for Manufacturing plugin.